Different families of Anthropic IAM roles handle transcripts and review work in an Enterprise Frontier Safeguards (EFS) customer-held S3 bucket on Claude Platform. Their trust policies share three requirements: the caller belongs to AWS account `804820989669`, its `aws:PrincipalOrgID` is Anthropic's AWS organization, and its ARN has no path, since `ArnNotLike` excludes `role/*/*`. The name pattern is where the two part ways. The transcripts role accepts callers named `anthropic-storage-broker-*`, and the review role accepts callers named `anthropic-review-broker-*`.